**Claude Tag credentials and Claude Tag domains compared**

Claude Tag credentials and Claude Tag domains are both things the Claude Tag API changes on a Bundle, the named set of tool access given to Claude in Slack. The API, in beta for Claude Enterprise organizations, treats them separately, with endpoints for each.

| | Own endpoints | Described by | Limits |
|---|---|---|---|
| Service credentials | Yes | Types | Yes |
| Allowed or blocked domains | Yes | Match fields | Yes |